**My understanding is that Claude can't do more in BillingMart than my own account is allowed to do. Correct?**

That is correct, according to BillingMart's listing in the Claude marketplace. Each tool in BillingMart's MCP server operates within the existing access rights of the connected user, so connecting Claude does not widen what that user can reach in the workspace. The connection itself is made through OAuth, an authorization standard in which a user grants an application access, and it comes with scoped permissions. Two limits therefore apply together: the scoped permissions of the OAuth connection, and the rights that the person already holds in BillingMart.